A procurement manager has been asked to sort security vendors by the problem each one solves, and she needs a way to organize those that build on Anthropic's model.

Anthropic supplied a grouping in its May 21, 2026 article "How our partners are putting Opus to work for cybersecurity," which placed partner work on Claude Opus in three areas. The first is testing offensively at scale, meaning attacking your own systems as an adversary would; Wiz, Palo Alto Networks and CrowdStrike appear there. The second is closing the gap between finding and fixing vulnerabilities, which covers Accenture, TrendAI and Deloitte. The third is deploying governed AI into production, where the article describes PwC.

If her colleagues' complaint is slow patching, the second group is the relevant one; if AI projects are stuck as pilots, the third is.